Sharing a Dropbox folder or file from within Claude can mean making a new shared link, reusing one, or examining a link. Each of these comes after confirmation, a condition stated in the feature list itself. The tool that provides this link handling is the Dropbox plugin for Claude, offered through the Claude plugin marketplace, which connects Claude to a user's Dropbox account.